# Tutorial: handling settings hook events from a Claude Code mod with `classic.`

Claude Code lets you configure hooks in settings files for events such as `Stop` and `PreToolUse`. A mod can handle those same settings hook events. To do so, put `classic.` in front of the event's name when you register the handler with `on`, so `Stop` becomes `classic.Stop`.

`Stop` fires when Claude finishes responding. The following hook uses it to report where the session's transcript is stored:

```javascript
on('classic.Stop', async ($, e, next) => {
  $.ui.log('Transcript saved at ' + e.transcript_path)
  return next(e)
})
```

Here `$` is the mods API, `e` is the event, and `next` is the next handler in the chain. After each response, a dim line in the transcript shows the path of the transcript file. The final `return next(e)` passes the event along, which means `Stop` hooks in your settings files still run and nothing changes about how the turn ends.

The `transcript_path` field is there because of a general rule: on `classic.` events, `e` carries the fields that the corresponding settings hooks read from stdin. There is one exception. For `classic.PreToolUse`, `e` describes the tool call and nothing else. The tool's name is in `e.tool`, and a built-in tool's arguments are fields on the event, like `e.command` for Bash:

```javascript
on('classic.PreToolUse', async ($, e, next) => {
  if (e.tool === 'Bash') $.ui.log('Bash command: ' + e.command)
  return next(e)
})
```

Before relying on either hook, consider where the mod will run. By default, the built-in guard skips `classic.` hooks in a mod you install when you are on a Team or Enterprise login or a managed machine.